**Headers of the Archive a Vault endpoint**

Archive a Vault, the beta Claude API endpoint at `POST /v1/vaults/{vault_id}/archive`, lists three headers, and each one is optional:

- `anthropic-version` takes a string.
- `anthropic-beta` takes an array of `AnthropicBeta` values.
- `anthropic-workspace-id` takes a string.

The endpoint archives a vault, an object that stores credentials for use by agents during sessions.